**Q: I've been reading about Anthropic's six-stage take on AI-driven software development and got to the part about writing code. What's the big idea there, before all the details?**

Build is Stage 3 of Anthropic's "The AI-native SDLC playbook," published August 21, 2026 (SDLC stands for software development lifecycle). The playbook states the stage's principle in two sentences: "Nothing is implemented without an accepted plan. Institutional knowledge becomes files the agent reads, and the guardrails run as code rather than as habits."

Each part has a concrete form. The accepted plan is produced in Claude Code's plan mode and committed as plan.md. Team knowledge goes into files such as CLAUDE.md, which the agent reads at the start of every session. The guardrails include hooks that block unsafe actions.